`nda-review`, the NDA triage skill in the commercial-legal plugin of Anthropic's claude-for-legal repository, directs Claude to read the playbook matching the company's side from the config: `### Sales-side playbook` or `### Purchasing-side playbook`. The output notes the side so the reviewer knows which playbook was applied. If the matching side is `[Not configured]`, Claude stops and tells the user that triage cannot proceed until they run:

```
/commercial-legal:cold-start-interview --side <side>
```